A Claude Cowork project created from a board-prep folder keeps three things attached: the materiality threshold (the cutoff above which a variance gets reported on the slides), the slide template and the CFO's preferred phrasing. Recurring values belong in the project instructions. With materiality stored there, a prompt phrase like "above our threshold" means the team's own number every month.